**When Claude answers thread messages meant for someone else**

Teammates talking to each other in a Slack thread may find Claude answering messages that nobody directed at it. The cause is an earlier mention: a single `@Claude` in a thread is enough for Claude Tag to follow the entire conversation there. A plain-language reply in that thread quiets it. Write something like "only respond when I @-mention you", and Claude Tag keeps to the rule for the remainder of that thread.